**What to send Claude when one of several tool calls fails**

Suppose a Claude API response requests two client tool calls, and the application's code succeeds on the first but hits an error on the second. Leaving the failed call out of the reply is incorrect. Each `tool_use` block in the assistant's content needs its own answer in the next `user` message, whatever the outcome, so the application sends two `tool_result` blocks. The one for the failed call can set `is_error` to `true`.